**Can I call my marketplace something like "Team Tools!" with a space? The validator says Claude Code can't install plugins from it.**

That name breaks the plugin id rule. Claude Code identifies a plugin as `plugin@marketplace`, and each half may contain only the letters a-z and A-Z, digits, `.`, `_` and `-`, and has to begin with a letter or digit. Spaces and `!` are out.

`claude plugin validate` treats a violation as an error. For the marketplace's `name`, the message begins `Claude Code cannot install plugins from marketplace "<name>"`. For an entry's `name`, it begins `Claude Code cannot install plugin "<name>"`. Rename whichever one is flagged; `team-tools` fits the rule.